An insurance-claims summarizer built on Claude Haiku 4.5 is moving between AWS access paths, and the developer assumes a single model string will carry across all of them.

AWS offers three routes to Claude Haiku 4.5, and each one names the model differently:

| Route | Model ID |
| :---- | :---- |
| Amazon Bedrock | `anthropic.claude-haiku-4-5` |
| Amazon Bedrock (bedrock-runtime) | `global.anthropic.claude-haiku-4-5-20251001-v1:0` |
| Claude Platform on AWS | `claude-haiku-4-5` |

The bedrock-runtime route is the `bedrock-runtime` endpoint with the InvokeModel and Converse APIs, and it uses the long Bedrock-style ID with the date and version suffix. Plain Amazon Bedrock takes the name with an `anthropic.` prefix, while Claude Platform on AWS takes the bare name. The developer should store the ID per route and select it by which endpoint the summarizer is calling.